**`claudeCode.spinnerVerbs` and `claudeCode.hideOnboarding`**

`claudeCode.spinnerVerbs` sets the verbs that the conversation spinner rotates through while a turn runs in the Claude Code VS Code extension. It takes the same `mode` and `verbs` fields as the `spinnerVerbs` setting of the Claude Code CLI. Its default value is:

```json
{"mode": "append", "verbs": []}
```

`claudeCode.hideOnboarding` is a separate appearance setting that defaults to `false`. Turning it on hides the onboarding checklist, which is marked by a graduation cap icon.